A monthly Claude Team plan with 10 Standard seats costs $250 in Anthropic's billing example. The math is $25 × 10 seats, and the amount is due on January 1, the first day of the billing cycle. These are US prices with taxes excluded, and both prices and plans are subject to change at Anthropic's discretion.